**Can I have failing thinking blocks discarded automatically while Claude Sonnet 5.5 runs in `"between_tools"` mode? And if not, can I at least see which ones fail?**

Automatic discarding is unavailable there, but visibility is possible. On Claude Sonnet 5.5, the thinking type `"between_tools"` takes the place of `"disabled"`, and it does not accept `block_binding`. A Claude API request that sends both returns a 400. As a result, `drop_block`, the mode that discards a thinking block whose earlier history was edited, cannot be used with `"between_tools"`.

To see the failures, leave `block_binding` out and send only the preserved-thinking beta header. On a request that gets no error, the response still lists each block that failed the edited-history check as `thinking_mismatch_allowed`.